**I've practiced for twenty years and I want this spelled out. When I use a Claude for Legal plugin on a memo, who answers for the legal positions in it?**

You do, according to the README of anthropics/claude-for-legal. Its wording is that "the attorney using the plugin — not the plugin, and not Anthropic — is responsible for the legal positions taken in their work product." Just before that sentence, the README notes that the law in many of the areas it covers is unsettled and evolving. A position that appears in your memo remains yours even when a plugin's framework or risk flag helped you reach it, since the README treats such content as an aid to the attorney's own analysis.